**Q: Where does the Managed Agents Sessions API break down prompt-cache writes and server tool calls?**

Two separate objects in the beta Managed Agents Sessions API on the Claude platform cover these. `BetaManagedAgentsCacheCreationUsage` reports the tokens used for prompt-cache creation, and it splits that usage by cache lifetime. `BetaManagedAgentsServerToolUsage` reports how many times server-executed tools were invoked, as a cumulative count, and it splits that count by tool.

The two measure different things: the first is token usage grouped by how long the cache lives, and the second is a running number of invocations grouped by which tool ran.